Deferring a custom tool's result on the Messages API requires one extra entry in the request's `tools` array, so that Claude has something to call when it has nothing else to do or say until the result arrives. That entry is the wait tool:

```json
{ "type": "wait_20261101", "name": "wait" }
```

It is declared alongside custom tools such as a build or test runner. The application answers wait calls itself in a hand-written tool loop, because the SDK's tool runner doesn't support async tools and replies with an error such as `Error: Tool 'wait' not found`. The model must be Claude Opus 4.8 or newer.